Checking the SDK Key and Secret is the step that the Zoom plugin for Claude advises when the SDK credentials might be invalid. The plugin's Video SDK troubleshooting reference names invalid credentials as the possible reason a Zoom Video SDK session cannot be joined when the attempt returns a particular error, which its table of join failures calls "Auth failed".